**Pre-launch checklist: configuring background compaction on Claude Platform**

Background compaction lets a conversation continue while a summary of its earlier messages is requested, and swaps the resulting compaction block in on arrival. Confirm these items before shipping it.

**Status.** The feature is in beta, with the beta header `compact-2026-09-04`.

**Platform.** The beta is offered on the Claude API, Amazon Bedrock, Claude Platform on AWS, Claude Models on Google Cloud (Google managed) and Microsoft Foundry. Callers on Amazon Bedrock `bedrock-runtime` use the InvokeModel API and send the beta inside the request body.

**Model.** Your model ID should be one of `claude-opus-5-6`, `claude-opus-5-5`, `claude-opus-5`, `claude-opus-4-8`, `claude-opus-4-7`, `claude-opus-4-6`, `claude-sonnet-5-6`, `claude-sonnet-5-5`, `claude-sonnet-5`, `claude-sonnet-4-6`, `claude-haiku-5-5`, `claude-fable-5-2`, `claude-fable-5-1`, `claude-fable-5`, `claude-mythos-5-2`, `claude-mythos-5-1`, `claude-mythos-5` or `claude-mythos-preview`. The Claude API offers all of these, and the list varies on other platforms.

**Request shape (Python SDK).** The summary call includes `compaction={"type": "summarize"}` and receives a copy of the history, while `sent` stores how many messages it holds:

```python
from concurrent.futures import ThreadPoolExecutor
import anthropic

client = anthropic.Anthropic()
executor = ThreadPoolExecutor(max_workers=1)

# When the conversation is large enough to compact:
sent = len(history)
pending = executor.submit(
    client.beta.messages.create,
    model="claude-opus-5-6",
    max_tokens=16000,
    system=SYSTEM,
    betas=["compact-2026-09-04"],
    messages=history.copy(),
    compaction={"type": "summarize"},
)
```

Here `history` is the list of conversation messages and `SYSTEM` is the conversation's system prompt.

**Ordinary turns.** The regular `client.beta.messages.create` calls that carry the conversation also pass `betas=["compact-2026-09-04"]`.